A capital or lowercase first letter separates the Claude SDK spellings of the beta fields that govern thinking blocks failing the preserved-thinking prefix check. In Go or C#, a developer configures `BlockBinding` and `PrefixMismatchBehavior`, then reads dropped blocks from `InputTransformations`. In PHP or Java, the same developer works with `blockBinding`, `prefixMismatchBehavior` and `inputTransformations`. Both sets stand for the underlying Claude API names, which Python uses as they are: `block_binding`, `prefix_mismatch_behavior` and `input_transformations`.